**What new teaching skills did Claude for Teachers get for back-to-school in 2026?**

Anthropic announced two on August 28, 2026, both co-developed with Learning Commons: Lesson preparation and Check for understanding. With Lesson preparation, Claude helps a teacher plan for the key moments of an upcoming lesson. Check for understanding builds short standards-aligned checks that surface what students are thinking, and it was available for math at launch. The two skills were announced together with Claude for Teachers for U.S. K-12 schools and districts.